Which property tells a Go or C# program the ID of the credential that it just deleted from a Claude Tag Bundle? In those two SDKs it is `BundleCredentialID`. A PHP program reads `bundleCredentialID`, which starts with a lowercase letter, and a Java program reads `bundleCredentialId`, which also ends in a lowercase `d`. All three spellings stand for one field in the delete response of the Claude Tag API (beta, Claude Enterprise organizations only), and that field is `bundle_credential_id`.